**I can list our organization webhook endpoints, but creating one gives me 403. Why?**

Your account's role lacks the permission that the request needs, and the error names the missing permission. That's what a `403` means for organization webhooks, the Claude API beta under `/v1/organizations/webhooks`.

Your symptoms match the `developer` organization role. With a personal key, a service account key, or an `org:admin` access token, the account's role decides what works: `developer` or `admin` can list and get endpoints, while creating, updating, deleting, and replacing a signing secret need `admin`. An `org:admin` token scoped to a workspace other than the default one can't make any of these requests. An Admin API key can make all of them.